**Order of the Claude Opus 5.6 eligibility cases**

The eligibility cases for Claude Opus 5.6 under legacy zero data retention (Legacy ZDR) form an ordered list, and the first match applies:

1. A platform that offers Claude to its own customers
2. A user of Claude through a cloud provider
3. An organization with an Anthropic account team
4. An organization with no account team

The list doesn't govern requests that use Enterprise Frontier Safeguards (EFS) or apps that use App Attest. Eligibility might also not reach requests made under the Cyber Verification Program.